Engineering leaders who want productivity data on Claude Code can find it in the product itself. Claude Code reports insights that include team insights, spend tracking, activity trends, the suggestion accept rate and the lines of code accepted. This built-in tracking is called Activity Metrics, and Anthropic describes it in Chapter 04, "Measuring ROI", of "Scaling agentic coding across your organization".